`betas` (List of String) is the one optional argument of the `anthropic_beta_external_storage` data source in the Anthropic Terraform provider. It lists values to send in the `anthropic-beta` header. They are sent in addition to the provider's own `betas` and in addition to `efs-2026-10-01`, a value that the data source always sends.